**A 404 right after creating a service account**

A provisioning script may create a service account (a non-human organization member for CI jobs and backend services) through the Claude Admin API and then get a 404 when it references that account moments later. The service account endpoints can lag behind creation, so a fresh object may briefly be not found or be missing from a list. In the Python SDK (`anthropic>=1.1.0`) the 404 surfaces as `anthropic.NotFoundError`, and the fix is to catch it, sleep and try again. The Claude Cookbook packages this as `retry_on_not_found(call, attempts=6, delay=5.0)`, which re-raises on the last attempt.

```python
grant = retry_on_not_found(
    lambda: client.beta.organization.service_accounts.workspaces.add(
        service_account.id, workspace_id=workspace.id, workspace_role="workspace_developer"
    )
)
```